Check A3 of the binder-gauntlet skill, from Anthropic's anthropics/life-sciences repository, sends controls through the identical protocol used for the designed binders. Positive controls are a natural partner or known binder of the target, extracted from a deposited complex if one exists, plus an engineered high-affinity variant if one is public. Negative controls are composition-preserving scrambles of several designs, a well-folded unrelated protein of similar size, and a decoy target, meaning an unrelated protein of the same fold class as the target. Any design that scores with the negatives fails this check.